**From a CSV to charts or new headlines**

A marketer with ad results in `@ads-performance.csv` can ask which headlines underperform and get 20 new variations that stay under 90 characters. An analyst with `@reports/q1-signups.csv` can ask for the key patterns, written to an HTML page with charts and opened in the browser. The file reaches the prompt by being dragged in or @-mentioned, where `@` references a file. Both jobs are Claude Code tasks, listed in its prompt library as "Generate variations from performance data" and "Analyze a data file."